The Bonsai plugin for Claude is organized into six key feature areas: CRM (customer relationship management), deals, proposals and contracts, projects, time tracking, and invoices. Bonsai is a business tool for freelancers, solopreneurs and consultants, and its Claude marketplace listing pairs each area with a sample request. The one for time tracking, for instance, is "Log 2 hours on the Acme project."